The write-spec skill in Anthropic's product-management plugin advises being ruthless about P0s, the Must-Have requirements a feature cannot ship without. Its reasoning is that the tighter the must-have list, the faster a team ships and learns. The skill states, "If everything is P0, nothing is P0," and says every must-have should be challenged with the question "Would we really not ship without this?"